An email with the subject "Parent Organization Update: New Member Organization Proposed" tells the Admins/Owners of a Claude or Claude Console organization that they've been invited to share another organization's single sign-on (SSO) setup, with 14 days allowed for approval. It is sent after someone in a Team or Enterprise organization on claude.ai goes to Merge Organizations, clicks "Invite," finds and selects the organization, clicks "Next," checks the member count and clicks "Invite" again. What that sequence creates is a merge proposal.